**`data_residency.workspace_geo`**

`workspace_geo` is a read-only String nested under `data_residency` in the `anthropic_beta_workspace` data source of the Anthropic Terraform provider. It names the geographic region used for workspace data storage. The value is immutable after the Workspace is created, and "us" is the only available value.

```hcl
data "anthropic_beta_workspace" "example" {
  workspace_id = var.workspace_id
}

output "storage_region" {
  value = data.anthropic_beta_workspace.example.data_residency.workspace_geo
}
```